**What comes back, and how often**

Daniel manages a regional sales team. Some of his number questions are one-offs before a meeting, and others he asks every single morning. Before relying on an assistant in Slack, he wants to know what an answer looks like and whether it can handle both kinds.

A data question sent to Claude Tag returns a chart with a short answer, posted in the Slack thread. The wording of the prompt decides whether it comes once or on a schedule. A message such as `@Claude show signup growth by week for the last quarter, and explain the two dips people were debating above.` produces a single result. A message that starts `@Claude every morning at 8` sets up a recurring post. Metrics stored in a data warehouse such as BigQuery or Snowflake need that warehouse connected to the channel.